**Are Claude Security findings stuck in the claude.ai interface? My team lives in our own tracker.**

They can leave it. Claude Security, the beta vulnerability-scanning feature for Claude Enterprise accounts, offers three routes for exporting findings into your organization's tracking and notification systems: the Claude Security API, the Claude Security connector, and webhooks. The API pulls findings into ticketing, vulnerability management, and reporting tools, using a personal access token created in Claude Security settings. The connector lets engineers bring up a finding in Claude or Claude Code. Webhooks, also created in Claude Security settings, push new-finding events to your systems in real time.